An application that depends on things saved in its current Anthropic organization won't find them moved along when it starts using Claude Models on Google Cloud (Anthropic managed). That offering uses a new organization, and the existing one keeps what was stored in it. Decide ahead of the cutover how to handle each of these stored resources: files, skills, batches, and Claude Managed Agents resources.